A self-employed bookkeeper named Helen wants to chart how many hours a week Claude sits open on her laptop. Her plan is to download her account data and add up the time in a spreadsheet.

The Claude data export doesn't suit this job. Anthropic records the time you have Claude open, but data exports don't include that record, so Helen's file won't contain it. What the export does carry is her saved monthly recaps, the usage summaries offered on Free, Pro, Max, and Ultra plans (not Team or Enterprise). For a sense of her rhythm, she can open the recap with memory on: on the web or Claude Desktop, go to **Settings > Wellbeing** and select "View" under **Reflect**. It shows her most active day, peak hour, total conversations, and a daily activity chart of conversations.